**Does "paused" mean a deployment can't start sessions at all?**

*I paused a Claude Managed Agents deployment to lock it completely while we review its prompt. That blocks every way of starting it, right?*

It doesn't. In Claude Managed Agents (beta), PauseDeployment suppresses only the scheduled triggers of a deployment, meaning the firings that come from its cron schedule. Manual runs remain allowed, so this request starts a run immediately even during the pause:

```
POST /v1/deployments/{deployment_id}/run
```

That behavior helps with your review, because you can try the agent on demand while the schedule stays quiet. It also means a pause is no lock: any script or teammate calling RunDeployment, or `client.beta.deployments.run` in the Python or TypeScript SDK, can still fire the deployment.